An AI governance lawyer is assessing a résumé screening tool for HR when the assessment raises data protection issues. He asks a privacy colleague which tool should take that part.

Her answer comes from the "plugin triangle" in Anthropic's claude-for-legal repository, where the AI governance, product counsel and privacy plugins are designed to work together. Two separate triggers lead to the same command. The privacy plugin detects when an AI use case involves personal data. The AI governance plugin (`ai-governance-legal`) detects when an impact assessment raises data protection issues, which is his case. Both hand off to:

```
/privacy-legal:pia-generation
```

One condition applies in both cases: the handoff works if that plugin is installed. The handoff is explicit, meaning that the plugin flags the need and states what question to answer there.